"Prompt evaluation" is the second module of the Claude Academy course "Building with the Claude API". After an introductory lesson that shares the module's name, it covers a typical eval (evaluation) workflow, generating test datasets, running the eval, model based grading and code based grading. The module ends with the "Quiz on prompt evaluation", listed at 5 minutes and numbered quiz 2 of 8.